**I have thinking turned on and keep seeing big cache writes on the Claude API. My payload diffs are clean, and cache diagnostics doesn't point anywhere. Surely any invalidation has to show up in what I send?**

Not always. Some Claude models strip thinking blocks from prior turns. If thinking is enabled and your model is one of those, the prompt cache invalidation happens on the server, so nothing in your request body reveals it. Cache diagnostics, the opt-in server-side comparison available on some platforms, can't localize it either.

The visible symptom is `cache_creation_input_tokens` in `usage` staying near the full conversation size on each request. Establish whether your model strips prior-turn thinking before searching further for a byte difference. An overrun of the 20-block lookback window is the other hidden cause to exclude.